The Batch API suits tasks that are not time-sensitive, and it is one of three cost measures for Claude agents apart from picking the right model. Prompt caching is another, reducing what repeated context costs. The third is monitoring: tracking token consumption shows where optimization is possible. Batch and caching discounts can be combined, but the Batch API discount doesn't apply to Claude Managed Agents sessions, which have no batch mode.